**Sorting current Anthropic entries from obsolete ones**

To decide which Anthropic entries belong in an allowlist for requests arriving from Anthropic, compare each one with the two listed fixed outbound IPv4 ranges, `153.61.208.0/20` and `160.79.104.0/21`. Entries matching the following lines should be deleted, because Anthropic has stopped sending from them:

```text
34.162.46.92/32
34.162.102.82/32
34.162.136.91/32
34.162.142.92/32
34.162.183.95/32
```

Anthropic calls this group its phased-out IP addresses.